# Decision guide: what users meet at launch in a Claude Desktop third-party deployment

Administrators of third-party (3P) deployments face four choices that shape a user's first view of Claude Desktop.

**Should new users start with a 1M context window?**
`modelPrefer1mContext`, added in v1.28929.0 (2026-08-11), defaults to `false`. Choose `true` to start users who have not yet picked a model on the 1M-context variant of the default model. It takes effect when the deployment marks or reports that model as 1M-capable, and auto-discovered models count. It does not move existing users with a saved selection, because saved selections are never changed.

**Should the app promote history import?**
Version 1.28929.0 also added `claudeAiImport.bannerBehavior` for the optional import banner on new tasks. Import itself depends on `claudeAiImport.enabled` being `true`.

- Keep `off`, the default, for no banner.
- Pick `detect` to reach only people with earlier sessions found on their computer.
- Pick `show` to reach everyone until they dismiss the banner or import.

**Should each user approve sign-in targets?**
A bootstrap server delivers configuration to the app, and some values wait on a one-time consent prompt. Version 1.26832.0 (2026-08-06) added to that prompt the settings that decide where users sign in for inference: gateway OIDC, Bedrock IAM Identity Center, the Vertex OAuth client and workforce identity, and the Azure AI Foundry Entra tenant and client. To accept these for everyone in advance, set `trustBootstrapDelivery` to `true` in the device-management profile.

**Should Code be available?**
If an administrator disables Code, users on v1.28929.0 see no Code tab. That release hid the tab entirely, where earlier versions had shown it greyed out.